**Which specification covers the format and which covers delivery**

Two specifications are involved when a directory holding a `SKILL.md` file and optional supporting files is served by a Model Context Protocol (MCP) server. The directory itself follows the Agent Skills specification (agentskills.io/specification), and that directory is what is called a skill. How a client finds it and fetches it over MCP is a separate matter, and that discovery and retrieval is defined by the MCP Skills extension, `io.modelcontextprotocol/skills`.